**Reading the MCP Inspector's Server Card import form**

Fields under **URL Variables** and **Headers** in the MCP Inspector web client (since 2.21.0) trace back to inputs that the Server Card's remote declares. A `*` label that blocks **Add Server** while empty comes from `isRequired`. A masked field with a reveal toggle, hidden in the preview too, comes from `isSecret`. A restricted select reflects `choices`, and pre-filled text reflects `default`. A read-only header marked "(fixed by the card)" has a fixed `value`. Number inputs and switches, whose values are converted to the string form the remote expects, result from a number or boolean `format`.